# How to turn off a WIF rule for a workspace with curl

These steps call Remove Federation Rule Workspace, a beta endpoint of the Claude API that disables a workload identity federation (WIF) rule for one workspace.

**1. Get the right credential.** You need an OAuth access token with the `org:admin` scope. One way to obtain it is this command:

```bash
ant auth login --scope org:admin
```

A workload identity federation rule can also supply the token. An Admin API key will not work, because this endpoint does not accept one.

**2. Set the variables.** Put the rule's ID in `FEDERATION_RULE_ID` and the workspace's ID in `WORKSPACE_ID`. The command below reads its bearer token from `ANTHROPIC_API_KEY`. Despite that name, the variable has to hold the OAuth access token from step 1.

**3. Send the request.**

```bash
curl https://api.anthropic.com/v1/organizations/federation_rules/$FEDERATION_RULE_ID/workspaces/$WORKSPACE_ID \
    -X DELETE \
    -H 'anthropic-version: 2026-10-21' \
    -H "Authorization: Bearer $ANTHROPIC_API_KEY"
```

The `anthropic-version` header is an optional string, set here to `2026-10-21`. A second optional header, `anthropic-beta`, takes an array of AnthropicBeta values, and this command leaves it out.

**4. Read the response.** On success the status is 200, and the JSON body has `type` equal to `"federation_rule_workspace_deleted"`. It also carries `federation_rule_id`, the rule's tagged ID, and `workspace_id`, the tagged ID of the workspace you named in the request. Compare those two values with the rule and workspace you meant to target.